`/privacy-legal:use-case-triage` is a command in the privacy-legal plugin of Anthropic's Claude for Legal. It decides among three outcomes for a use case: a Privacy Impact Assessment (PIA) is needed, a GDPR DPIA (data protection impact assessment) is needed, or the use case can proceed. A second command, `/privacy-legal:pia-generation`, generates a Privacy Impact Assessment in house format. Both produce drafts for attorney review, not legal conclusions.